Aisha, a developer two years into her career, wants more responsibility in the Model Context Protocol (MCP) project. She keeps seeing titles such as "Core Maintainer" in governance text and wonders where they are defined and how anyone moves up.

Two companion Specification Enhancement Proposals (SEPs) answer her. SEP-2148, the MCP Contributor Ladder, defines the org-wide contributor roles: Member, Maintainer, Core Maintainer and Lead Maintainer. SEP-2149, created on 2025-01-15 and now Final, governs MCP's Working Groups and Interest Groups and refers to those roles throughout. It also states that group participation is a recognized pathway to advancement on the ladder. Aisha can read SEP-2148 for the roles, then join a Working Group (deliverables such as proposals and code) or an Interest Group (discussion and requirements). SEP-2149 preserves the accepted design; the current MCP specification and changelog are authoritative.